So that Anthropic's security analysts know where to put their attention, incoming alerts reach them already carrying a confidence score and a disposition. The four dispositions are false positive, true positive, malicious and expected behavior. Before any human looks, Claude has used tools to gather added context from sources such as data warehouses, code repositories, internal documentation and Slack messages. This first pass is performed by CLUE Triage, a component of Anthropic's CLUE detection and response platform.